**Does Anthropic's PHP SDK use static calls or some factory for Claude Managed Agents? I can't guess the entry point.**

The entry point is a property chain on your client object. In the Anthropic PHP SDK, Managed Agents support is in beta, so agents sit under the `beta` property:

```php
$client->beta->agents
```

The parameter classes that you pass to the Managed Agents methods share one prefix, `BetaManagedAgents*`, where the asterisk stands for the rest of the class name. Searching for `BetaManagedAgents` brings up those classes. The code lives in the `anthropic-sdk-php` repository at `https://github.com/anthropics/anthropic-sdk-php`, which is the place to confirm a class name or method signature before you write the call.